**Porting our advisor integration from the Claude API to Claude Managed Agents. Apart from where it's declared, what won't carry over?**

Two parts of your code will need rework. The first is the settings: the Claude Managed Agents advisor offers no `max_uses`, `max_tokens` or `caching` options, so any values that you set for those on the Claude API advisor tool (beta `advisor-tool-2026-03-01`) have nowhere to go.

The second is how advice reaches you. The advisor tool puts it in `advisor_tool_result` blocks in the response, while Managed Agents delivers it as thread events on the session's event stream. Code that scans responses for those blocks has to read the stream instead. The declaration itself becomes `{"type": "enabled", "model": ...}`, placed as the `advisor` member of the agent's `multiagent` block.